Preparing a quote can be handed to Claude in three steps, according to an example in Anthropic's Claude changelog. An estimator can have Claude first read the request a customer sent, then compare costs on similar jobs, and finally draft the quote. Anthropic gives this as a use of the Claude for Manufacturing plugin, whose skills are built to finish with a person's review.